Clients such as `ssh`, `nc` and `git-remote-http` speak wire protocols that OpenShell's L7 inspection cannot see into. Provided such a client can use the explicit proxy, NVIDIA's Policy Advisor guide (v0.1.2) has the agent leave `protocol` out of the proposed rule and keep TLS handling at its default. Two settings are off limits for proposals, since they skip application-authority inspection and need an administrator to add the rule explicitly: `protocol: tcp` and `tls: skip`.